`resume_reason`, the TypeScript Agent SDK field (v0.3.268 or later) that says why a turn continues one that a restart interrupted under `CLAUDE_CODE_RESUME_INTERRUPTED_TURN`, appears on two kinds of frame. The first is the continued turn's result: Claude Code sets it on both the success and error arms, whether or not that result carries `user_message_uuid`. The second is the continued turn's reply frames, limited to those that carry `user_message_uuid`, the echoed `uuid` of the message the turn answers.